Zoom Workspaces reservation endpoints, as mapped in the Zoom plugin's granular-scopes reference in Anthropic's knowledge-work-plugins repository, use these OAuth scopes: `workspace:write:reservation` to create, `workspace:update:reservation` to update, `workspace:delete:reservation` to delete, `workspace:read:reservation` to get one by reservationId, `workspace:read:list_reservations` to get a workspace's reservations, and `workspace:write:events` to check in or out. Each has an `:admin` variant too. Get a user's workspace's reservations differs, being listed only with `workspace:read:list_reservations:admin`.